Every request from a board-game rules helper starts with the same sixty pages of rules, and the developer believes Claude is reusing that text instead of billing it in full. He isn't sure, though, and he recently added the current time to the top of the prompt.

The feature involved is prompt caching, and a quick health check settles the question with three confirmations:

- Cache breakpoints are set.
- The cached prefix contains no dynamic content.
- `cache_read_input_tokens` is nonzero in responses.

His timestamp is dynamic content, so the second item fails as long as it stays inside the cached prefix. After taking it out of the prefix, he should look at `cache_read_input_tokens` in the responses again. Silent invalidation is the dominant way caching fails, so the number in the response is the evidence to rely on.